**Configure options and Configure in Claude Code's plugin menu**

**Configure options** and **Configure** are two separate items in a plugin's details menu on the **Installed** tab of Claude Code's `/plugin` panel. **Configure options** is shown when the plugin's manifest declares `userConfig` options you can change, and it opens the dialog for those options. **Configure** is shown when a marketplace plugin includes a bundled MCP server, and it sets that server's own `user_config` settings. A single plugin can display both items.